**`programs.edc`**

`programs.edc` is a field on a Claude Platform user profile that reports Enterprise Data Controls. A platform can't offer Enterprise Data Controls to its customers, so the field doesn't apply when the platform tracks customers in Enterprise Frontier Safeguards (EFS). A customer's EFS status is in a different field on the user profile, `programs.efs`.